# Questions and Answers: How an MCP Tool Signals the Next Step

The patterns below appear in the Node/TypeScript guide of Anthropic's mcp-builder skill (anthropics/skills repository), which is for projects already on v1 of `@modelcontextprotocol/sdk`.

**How does a caller know that more results exist?**
A list response holds `total`, `count`, `offset`, `items`, `has_more` and `next_offset`. When `total` is greater than the offset plus the number of items returned, `has_more` is true and `next_offset` equals that sum. Otherwise `next_offset` is `undefined`.

**What happens when a result is longer than `CHARACTER_LIMIT`, the 25000-character maximum?**
About half of the items are kept, never fewer than one, and the response explains the cut:

```typescript
const truncatedData = data.slice(0, Math.max(1, data.length / 2));
response.data = truncatedData;
response.truncated = true;
response.truncation_message =
  `Response truncated from ${data.length} to ${truncatedData.length} items. ` +
  `Use 'offset' parameter or add filters to see more results.`;
```

**What does the caller see when an API request fails?**
The function `handleApiError(error: unknown): string` produces clear, actionable text. After testing `error instanceof AxiosError`, it maps the HTTP status to a message:

| Status | Message |
|---|---|
| 404 | "Error: Resource not found. Please check the ID is correct." |
| 403 | "Error: Permission denied. You don't have access to this resource." |
| 429 | "Error: Rate limit exceeded. Please wait before making more requests." |

Any other status is reported as "Error: API request failed with status" followed by the status number.

**What if there is no response at all?**
An Axios error without a response and with `error.code === "ECONNABORTED"` yields "Error: Request timed out. Please try again." Remaining cases begin with "Error: Unexpected error occurred:" and add the detail from `error instanceof Error ? error.message : String(error)`.